An online newsroom's tooling team already has a lead agent that coordinates a set list of helper agents, including a fact checker and a copy editor. Now an editor wants an occasional sweep through hundreds of archived articles. The developers suspect that they must choose between the helper list and large staged background jobs, or maintain two separate agents.

Claude Managed Agents does not force that choice. Dynamic workflows, in which an agent runs many agents in phases as a background workflow run, can be combined with a roster of agents. The `workflows: {type: "enabled"}` setting goes in the same `multiagent` configuration that holds `subagents`:

```
multiagent: {type: "multiagent_20261001", subagents: {...}, workflows: {type: "enabled"}}
```

Here `{...}` stands for the subagent settings. The team keeps its roster, adds the `workflows` entry, and writes the system-prompt line that says when to start a run.